**Couldn't the agent just look up the answer online?**

If Claude can search the web during DeepResearch Bench II, it seems it could find the article that the task came from.

**Answer:** Anthropic filtered that out. In its November 2026 runs of Claude Sonnet 5.5, Opus 5.5, Fable 5.1, and Fable 5.2, each task's source article was removed from reach, along with the benchmark's own paper and dataset. The agent worked with search and fetch tools hosted by the evaluation harness, over an Anthropic web index holding nothing dated after March 17, 2026. It had no shell. The agent made 12 to 33 searches per task, counting refused attempts, and about a quarter of its fetches returned an error.